Layering is the design goal behind additive custom roles on Claude Enterprise plans. A base role covers common features, and additional roles add specific capabilities and admin permissions on top. Consider a member in two groups. The "All Users" group is assigned a "Standard Access" role with web search and memory, and the "Engineering" group is assigned a "Developer" role with Cowork and Claude Code. That member gets all four features: web search, memory, Cowork and Claude Code.